**Two orgs, same script for Claude Academy enrollments. One key returns 400, the other 404. Why different errors?**

The organization behind each key is the likely cause, and the two errors point at different problems with it. On the Admin API's `GET /v1/organizations/academy/enrollments`, a 400 reading `this endpoint is not supported for this organization type` means the key's organization isn't a Claude Enterprise organization. A 404 is what a key for a parent organization gets.

Both are fixed by using a key created in claude.ai in the Claude Enterprise organization whose enrollments you want. One caution on the 404: an organization with HIPAA readiness enabled gets an identical 404, and no key change fixes that one because the endpoint isn't available to it.